**I reopened the EFS storage dialog in the Claude Console after a week away and I'm staring at "Create in AWS". What now, and when can workspaces use the bucket?**

It depends on whether that step's file has been run. If it has, go straight to **Test setup**. If it hasn't, select **CloudFormation**, **Terraform**, or **Your own tooling**, and create the AWS resources first.

Clicking **Test setup** has Anthropic check your Amazon S3 bucket, its key, and the roles for Sealed Safety Data, and list anything to fix. It doesn't read any role's permissions or trust policy, so compare hand-built roles with the template yourself. Select the bucket for workspaces only once the test passes. Customer-owned storage is part of Enterprise Frontier Safeguards (EFS), which is in beta.